The `id` field of a `BetaFederationRule` object identifies one federation rule, meaning an authorization rule that binds an external OIDC identity to Anthropic. In the example response of the Claude API's beta Update Federation Rule endpoint, the value begins with the prefix `fdrl_`. A rule's ID is what fills the `federation_rule_id` path parameter of `POST /v1/organizations/federation_rules/{federation_rule_id}`, a call that needs an OAuth access token with the `org:admin` scope and refuses Admin API keys.

```json
{
  "id": "fdrl_01SDCCSbTxrXDpWc1phhtcfK"
}
```